If your company signed zero data retention (ZDR) terms somewhere other than the Verification Portal, ask your Anthropic account team before routing requests through a workspace you just created for ZDR-eligible or ineligible customers. Every company creating such a workspace on the Claude API, Claude Platform on AWS, or Claude Models on Google Cloud (Anthropic managed) also has settings to inspect first: rate limits, spend limits, and data residency when US-only inference is in use. The reason is that a new workspace inherits nothing from the settings of existing workspaces.